**Q: I've kept books for years, and I assumed that if an invoice covers three jobs with no breakdown, the ap-processor skill just divides it into thirds. Is that the fallback?**

No. The ap-processor skill in Anthropic's small-business plugin explicitly tells Claude not to spread a multi-job invoice evenly across jobs as a default. Its coding rules call an even split across three jobs "a fabricated allocation that will show up later as a margin number nobody can explain." The accepted bases for a split are job references on the invoice lines or an allocation that the owner gives. If the split is genuinely unknown, the instruction is to code the whole bill to the most likely job and flag it as unsplit.